**Questions and Answers on Randomization and Blinding in the NIH-FDA Protocol Template**

These answers concern Section 6.3 of the template for NIH-funded Phase 2 and 3 IND/IDE trials, included in the clinical-trial-protocol skill in Anthropic's anthropics/healthcare repository.

*How much may the protocol reveal about group assignment?*
Enough to describe, in prose or a table, how participants are placed in study groups, but nothing so specific that blinding or randomization might be compromised. The intervention-to-placebo ratio is an example of what may be stated.

*What changes if randomization is adaptive?*
Adaptive randomization, or any other covariate balancing/minimization method, calls for a cross link to the analysis methods in Section 9, Statistical Considerations.

*Where can writers find bias-avoidance techniques?*
The template points to the ICH Guidance for Industry E9 Statistical Principles for Clinical Trials.

*What must be said about breaking the blind?*
The protocol should address maintenance of randomization codes and blinding, along with timing and procedures for planned and unplanned code breaks. It states when unblinding may occur, who may do it, and by what criteria the study blind or participant code is broken. Circumstances for unblinding an individual or all participants, serious adverse events (SAEs) for example, are discussed, and the recipient of reports on intentional and unintentional breaks is indicated.

*Can a protocol treat blinding as unnecessary?*
It can, for some or all observations, but the reasoning should be explained. In the template's examples, a random-zero sphygmomanometer removes possible observer bias from blood pressure readings, and Holter tapes are often read by automated systems presumed immune to such bias.

*What if blinding is wanted but cannot be done?*
The protocol should then discuss the reasons and their implications.